Vocabulary gaps, thin background knowledge and weak inference skills are the more likely causes of below-level comprehension difficulty in grades 6–12, according to the ELA (English language arts) reference of Anthropic's `k12-lesson-differentiation` skill. Consequently, teacher plans for those grades do not carry the skill's foundational literacy flag, the note about decoding or fluency barriers. One exception is allowed: the flag may be included when a specific signal points to a late-identified reading disability.